In Anthropic's employment-legal plugin, the `termination-review` skill directs Claude to research the notices a jurisdiction requires at termination. Its examples are state unemployment notices, continuation-coverage notices beyond federal COBRA, and benefits continuation. When the termination is part of a larger reduction, the skill adds mass-layoff and plant-closing notices: Claude researches the federal WARN Act and any state "mini-WARN" law or local ordinance that may apply. The skill notes that coverage thresholds and notice periods differ among these.